A contractor hired by a gym chain has cluster access and is ready to repair Claude's connection to the class-booking system. She needs the right address and perhaps new tokens, and she doesn't know whom to ask.

The person to bring in is an Owner of the Claude Enterprise organization, meaning someone with the Owner or Primary Owner role. The Owner opens the MCP tunnel's page from **Organization settings > Tunnels** in claude.ai (https://claude.ai/admin-settings/tunnels).

While the contractor corrects the wrong domain or ID, the Owner does these jobs on the correct tunnel's page:

- reads the correct domain and ID
- provides a connect token or a setup token when one is needed
- looks for the install's certificate authority (CA), and adds a supplied CA that isn't there

If that page shows a research preview tunnel, the correction applies only on release 3.0.0 or later.